**Listing only the direct children of a prefix**

Listing memories under a path prefix can cover everything below it or stop at the first level. Passing `1` restricts the list to direct children of `path_prefix`, with anything deeper collected into `memory_prefix` items. Leaving the default `0` returns all memories beneath the prefix. In the Anthropic Terraform provider, this number is `depth`, a field of `find_one_by` on the `anthropic_beta_memory` data source.

```hcl
data "anthropic_beta_memory" "example" {
  memory_store_id = "memstore_..."
  find_one_by = {
    depth = 1
  }
}
```